Copying a snippet from a colleague's chat message, a new hire on a ferry operator's timetable tool gets unresolved-name errors in Rust. The snippet sends a PDF of tide tables to Claude, but its `use` lines were cut off, and she has been guessing that every type lives in one module.

The types for working with the Files API in the Anthropic Rust SDK come from two places. `Upload`, which describes a file to send, is at the top level of the `anthropic` crate. `ContentBlockParam` and `DocumentBlockParam`, which build the pieces of a message, are in `anthropic::types::messages`:

```rust
use anthropic::Upload;
use anthropic::types::messages::{ContentBlockParam, DocumentBlockParam};
```

With those lines in place, `Upload::from_path("tides.pdf")` starts the upload, `DocumentBlockParam::from_file_id(&file.id)` points a message at the uploaded PDF, and `ContentBlockParam::text(...)` adds the question that goes with it.